**MCP tunnel availability by platform**

MCP tunnels are a research preview feature for Claude Managed Agents (beta) that requires an access request. A tunnel makes a private MCP server reachable, and it works with both a cloud environment and a self-hosted sandbox. The platform is the limiting factor: only the Claude API offers MCP tunnels. Neither Claude Platform on AWS nor Claude Models on Google Cloud (Anthropic managed) has them, under either environment option.